A platform engineer wants an agent to call an outside API from its sandbox without ever holding the real key. Claude Managed Agents handles this with vault credentials, which are stored secrets represented in the sandbox by placeholders. The `injection_location` field on each credential controls where in a request the placeholder may be swapped for the real value at egress, the point where the request leaves the sandbox.

In Anthropic's road trip planner quickstart, the sandbox sends a request like this one to `developer.nps.gov`:

```
curl -H "X-Api-Key: $NATIONAL_PARK_SERVICE_API_KEY"
```

That environment variable is an opaque placeholder. Egress swaps in the real key when the host and the location are both allowed, so the agent authenticates to the vendor with a key that it never holds.